**Read test for a Claude Tag Google connector**

The read test confirms that a Claude Tag Google connector for Drive, Calendar, or Gmail actually works. It follows the access check, in which you post this in a new thread in a channel where the connector is on:

```text
@Claude what can you access from this channel?
```

Staying in that same thread, ask Claude to read something from the service, such as today's calendar events or a named document. With Google sign-in, share the relevant folders and calendars with the signed-in account before testing, since the connector sees only what that account can see.